**Link cards compared: Claude on the web, on iPhone, and on Android**

A link card is one of three card types, alongside quiz cards and translation cards, that Anthropic announced for the Claude apps for iPhone and Android. The announcement came in the claude.com changelog entry "Quiz, translation, and link cards on mobile", which said that the cards are like those on claude.ai and described them as rolling out.

**What matches the web.** A link card on either phone fetches one thing from the linked site, which is the site's icon. It does not load the page, and it does not load the page's image. The title and text on the card are written by Claude. The changelog describes this as working the way it does on the web.

**What the two phones share.** In both mobile apps, tapping a link card asks the user before it opens the link outside the app.

**Where Android differs.** On Android, a site that the user chose to remember opens without asking. The changelog gives this exception for Android only.

| Behavior | iPhone app | Android app |
|---|---|---|
| Loads the site's icon | Yes | Yes |
| Loads the page or its image | No | No |
| Author of the card's title and text | Claude | Claude |
| Asks before opening the link outside the app | Yes | Yes, except for a site the user chose to remember |